The bot gets into the weekly staff meeting, but it is refused when it tries to capture the sound. Marco, who builds internal tools for a nonprofit, checks the log and sees that `CanStartRawRecording()` from the Zoom Meeting SDK for Linux returned `SDKERR_NO_PERMISSION`. The Linux transcription bot guide in the partner-built Zoom plugin lists this problem as "Raw Recording Permission Denied" and gives three fixes, any one of which is enough. The first is to make the bot host or co-host of the meeting. The second is to use a recording token from the Zoom REST API, through the meetingLocalRecordingJoinToken operation. The third is for the host to grant recording permission manually. Because the director hosts the call herself and is happy to approve the bot, Marco asks her to grant permission by hand.